**Memo to a product owner: trimming output in a streaming Claude chat product**

Our assistant streams replies from the Claude API, and users judge it by how long they wait. This memo explains why I propose prompting for fewer output tokens and what you would be agreeing to.

*Why this lever ranks higher for us.* Output tokens affect response time as well as the bill. In a latency-bound product like ours, each streamed token is delay the user perceives directly, so prompting that reduces output moves up the priority list.

*What evidence exists.* One customer reported cutting output tokens by about 11% while quality stayed flat or rose. That number is self-reported by a practitioner, with no benchmark measurement behind it and no model version attached. It justifies a trial on our eval and should not be used as a forecast.

*What you give up.* If we use a brevity cap, an instruction limiting reply length, the money is saved because answers get shorter. Reply quality can be the price, so the decision is yours. My results will show the shift in median reply length alongside the cost saving.

*What the instruction itself costs.* The new wording becomes a standing directive, sent on every request. I will price its tokens at the real cache-adjusted rate, which reflects what we actually pay once prompt caching is accounted for, and count the edit as a saving only if it nets positive after that charge.